**Q: In what sequence should a Zoom Video SDK app on Windows set things up? I'm unsure whether listeners come before or after joining.**

Listeners come first. The Video SDK Windows preflight runbook in the partner-built Zoom plugin (anthropics/knowledge-work-plugins) gives this lifecycle order:

1. Initialize the SDK client/context and register event listeners.
2. Generate or fetch the session token from the backend.
3. Join the session and establish media streams.
4. Handle participant, media and control events during the active session.

Registering event listeners belongs to the same first step as initialization, so it happens before the token is fetched and two steps before the join. Media streams are established as part of the join step.